**Code review: a draft Safety Case response file**

This draft answers a Safety Case, Anthropic's request to investigate messages under Enterprise Frontier Safeguards (beta) on Claude Platform. It was saved with Windows PowerShell 5.1.

```json
{
  "schema_version": "1",
  "case_id": "rvc_01Hq3Zt8KpWv5NcR2yLbXs7D",
  "submitted_at": "2026-11-25T16:02:10",
  "determination": "no_violation",
  "policy_categories": ["cyber"],
  "verdicts": null,
  "reviewer": "team-a"
}
```

1. `schema_version` is a string here, and only the number `1` is accepted.
2. `submitted_at` lacks an offset. Use ISO 8601 with one, such as `Z`.
3. `reviewer` must go. The required fields are `schema_version`, `case_id`, `submitted_at` and `determination` (`violation` or `no_violation`), and nothing else is allowed except `policy_categories` and `verdicts`.
4. A `no_violation` finding takes no categories, so drop `policy_categories` or make it empty. A `violation` finding would need one to four distinct values, drawn from the case's own list or `other`.
5. `verdicts` can be omitted but not set to `null`. If used, every entry gives an `item_id` from this case, listed only once, plus a `determination` and, for `violation`, an optional `policy_category`. Partial coverage of messages is fine.
6. Windows PowerShell 5.1 adds a byte order mark, so Anthropic would treat this file as no response. The file must be plain JSON, 256 kB at most, free of repeated keys, and stored with the bucket's default encryption.

The corrected content is:

```json
{
  "schema_version": 1,
  "case_id": "rvc_01Hq3Zt8KpWv5NcR2yLbXs7D",
  "submitted_at": "2026-11-25T16:02:10Z",
  "determination": "no_violation"
}
```

Anthropic sends no report about invalid files, so these checks fall to the team. The file can be replaced until Anthropic reads a valid response. That first valid one counts and can't be changed.